Three encryption keys in a publishing company's Claude organization are labelled "key", "key2" and "new key". The IT manager keeps a spreadsheet on the side to remember which is which.

She can put meaningful labels on the keys themselves. Each key is an external key config, an organization-level CMEK record, and the Claude API's beta Update External Key endpoint accepts a `display_name` body parameter. It is a human-friendly display name, given as a string of 1 to 255 characters or as null. An empty string falls below the minimum length.

The request goes to `POST /v1/organizations/external_keys/{external_key_id}` with a body such as:

```json
{"display_name": "prod-us-key"}
```

`display_name` is always editable, even when workspaces already reference the config. The other fields, `geo` and `provider_config`, keep their values because the body omits them.